**Keys applied as managed policy**

Managed policy is one of two routes by which Claude Desktop on 3P passes its configuration keys to Code sessions; the other is passing them directly as always applied keys. A key on the managed policy route, such as `allowedEgressHosts` or `deniedPluginMcpServers`, is translated into Claude Code managed settings and supplied to the session as policy. It takes precedence over user and project settings. A separate Claude Code policy, if the organization has deployed one, can replace it.